**Handling titles, URLs and downloads that come from the web**

A downloaded file, a file name, a page title or a URL collected while a model browses should not be run, saved as trusted data or passed along without a check. The reason is that websites influence what the model does next, and a hostile one may aim for internal services, the host's files or an action with real consequences. This rule applies to the browser toolset of the Anthropic Python SDK (`browser_toolset_20260801`, on `client.beta.messages`). Nothing is stripped from addresses either, so embedded credentials and `data:` bodies are visible to the model and to the `confirm` callback.